A biology lab's research engineer, Oskar, asks Claude to process measurements and save a chart. He scans the printed text for words such as "error" or "saved" to work out what happened. The beta Claude Messages API reports these things in separate fields. A `code_execution_result`, one of the content forms of a `code_execution_tool_result` block, has `stdout` for standard output, `stderr` for standard error, a numeric `return_code`, and a `content` array. Each entry in that array has the type `code_execution_output` and a `file_id` string.

```json
{
  "type": "code_execution_result",
  "stdout": "42 samples processed",
  "stderr": "",
  "return_code": 0,
  "content": [
    {"type": "code_execution_output", "file_id": "<file id>"}
  ]
}
```

Oskar can read `return_code` and `stderr` to judge the run and collect the file identifiers from `content`. All four fields are required when he sends the object in a request.